# Decision guide: which ERP and sourcing settings to fill in

A plant setting up Claude for Manufacturing, a plugin in Anthropic's `claude-plugins-official` repository, can judge which profile settings matter most by what the skills do without them. The plugin's config profile contract defines each behavior below.

**If ERP data must be pulled at all,** set the scope for plant parts and locations. Until then `data-consolidate` and every other ERP reader report *scope not set* as a gap, pull nothing whose scope they would have to guess, and offer the item prefix they saw as a question.

**If quotes or supplier packages are going out,** set where the ERP keeps the part revision. Otherwise the revision check in `supplier-quote-request` and `quote-build` says where it looked and that the location is not set, and its hard stop holds.

**If costs live in particular ERP fields,** name those fields. The fallback for `quote-build`, `supplier-quote-request` and `daily-production-report` is standard cost, then average, then last purchase price, with the field named for each figure. A field equal to the sell price never counts as a cost.

**If work orders come from somewhere other than the ERP,** record their source. `data-consolidate` otherwise treats the ERP as the source, and where it returns none, says so once instead of reporting every MES (manufacturing execution system) row unmatched.

**If supplier requests need vetted content,** supply approved suppliers plus standards and clauses. Without the first, candidates come from ERP vendors only, every one flagged as not confirmed approved. Without the second, clauses found on the part record are listed as unverified.

**If bid decisions or daily figures matter,** add the capability profile and approved normalizations (data fixes). Without capability, `customer-inquiry-intake` gives a constraint-free bid/no-bid recommendation and must say so. Without normalizations, `data-consolidate`, `morning-plant-pulse` and `daily-production-report` propose every fix again and mark affected figures provisional.